**Some of my Claude API refusals suggest another model and some don't. What controls that, and can I just retry on whatever it names?**

The field you're seeing is `recommended_model`, part of the `stop_details` object on a response with `stop_reason: "refusal"`. It shows up only when the request set `fallbacks`, so a request without that parameter won't get it. Treat the value as a hint. Your request isn't guaranteed to be valid for the named model, so a retry there shouldn't be assumed to work unchanged.

Two more `stop_details` fields are conditional in a similar way: `fallback_credit_token` and `fallback_has_prefill_claim` appear when you use one of the fallback credit betas.